A team lead at a design agency reads back one Slack channel's Claude configuration and finds several values are null, even though Claude clearly follows some setting there. The explanation lies in how Get Slack Channel, a Claude Tag endpoint in Anthropic's beta API, answers by default: `settings` shows only what the channel itself stores, and a null means the setting is not set on the channel and is inherited. To see what actually applies, the lead adds a flag:

```
GET /v1/organizations/claude_tag/slack_channels/{id}?include_inherited=true
```

Now `settings` reflects the settings levels above the channel as well. When one of those levels could not be read, the request fails with 503 instead of resolving against it.